A team building an invoice-processing tool in Go meets a Claude API response value that can arrive either as an object or as a simple value. Browsing the struct, a developer finds the object's properties and wonders where a bare value would end up, since it has no JSON key of its own.

In the Anthropic Go SDK, a value with several possible forms is a response union, modeled as one flattened struct that holds the fields of every object variant. When such a union also contains primitive values, the SDK puts the primitive fields in that same struct, next to the object properties. Two marks identify them: the field name begins with `Of`, and the field has the tag `json:"...,inline"`.

To read the primitive form, the developer opens the union's struct definition, finds the `Of`-prefixed field with the inline tag, and reads the value there.